# Worked example: a PR walkthrough that can update an issue

Priya wants her reviewer, Tomás, to follow the reasoning behind a pull request. In Claude Code she asks for an artifact, a live page published to claude.ai:

```text
Make an artifact that walks through this PR. Render the diff with margin annotations and color-code findings by severity.
```

The result shows the diff with notes beside the lines they explain, so Tomás can read the reasoning and the code together.

Next she asks Claude for a live section showing the related issue through an MCP connector from her claude.ai account, plus a button that updates the issue. Connector calls from artifacts need Claude Code v2.1.209 or later on a Pro, Max, Ultra, Team, or Enterprise plan. She shares the page within her organization.

Tomás opens it. Ahead of the page's first connector call, claude.ai asks for his permission, and he declines by reflex. The annotated diff still renders, but the live issue section doesn't. His denial applies for the remainder of that page load, so he reloads and the permission ask returns.

This time he approves, yet the section remains empty because he has never connected that connector. He adds it at claude.ai/customize/connectors and reloads once more, and the issue appears.

After reviewing, he selects the update button. It invokes a connector tool with a side effect, and the update goes through Tomás's account because he is the one who selected the control. Had Priya selected it, her account would have been used. A control that posts a message behaves the same way.